The `passthrough` access type and the two-profile setup address two kinds of end customer under Enterprise Frontier Safeguards (EFS) on Amazon Bedrock. A user profile identifies an end customer to Anthropic. Its access type is set to `passthrough` when the customer buys API access from the platform. Two user profiles are used when the customer serves Claude to customers of their own, because EFS extends to their internal use only.